**"Block all desktop extensions" for Claude Desktop**

"Block all desktop extensions" is an option in Organization settings > Plugins > Connectors, available in beta to owners on the Enterprise plan. Choosing it has two results in Claude Desktop: extensions that are already installed stop working, and no extension can be installed. It requires Claude Desktop 4.29.0 or later and no MDM tool. The option follows the organization's account, so a personal account isn't affected, and a matching policy key set on a computer overrides it there.